An XML template prompt gives Claude the whole structure of the output to fill in. It opens with an instruction such as "Structure the report like this:" and then shows the tags with placeholder values. A shortened version:

```text
Structure the report like this:

<report>
    <summary>
        <metric name="total_revenue">$0.00</metric>
    </summary>
    <top_products>
        <product>
            <name>Product Name</name>
        </product>
        ...
    </top_products>
</report>
```

Placeholders such as `$0.00` and `Product Name` stand in for the real values, and `...` marks an element that repeats. The pattern makes XML responses from the Claude API more consistent.